**Tablets and similar devices in the Zoom Meeting SDK for Web**

The Zoom Meeting SDK for Web treats tablets and similar devices as equivalent to a platform it already covers. An iPad has the same support as iOS Safari. Android tablets match Android browsers. Microsoft Surface devices match Windows desktop browsers, and Chromebooks match desktop Chrome. These equivalences are listed in the browser support reference of the Zoom plugin, a partner-built Claude plugin in the anthropics/knowledge-work-plugins repository.